Force-directed auto-layout, as the concept-map template in the Playground plugin's playground skill describes it, is a simple spring simulation that positions the nodes of a map automatically. Every pair of nodes repels each other, while nodes joined by an edge attract along that edge. The simulation is iterated 100-200 times with damping. Users trigger it from one of the playground's action buttons.